A recruiting assistant on the Claude API reaches candidates by running shell commands against a mail service. One afternoon it sends a rejection that the recruiter had not yet decided on. The developer wants a confirmation step, but prompting for every shell command would make the assistant tiresome to use.

Actions that require gating, meaning a check before they run, are natural candidates for dedicated tools. Reversibility is a useful criterion for choosing them. Hard-to-reverse actions such as external API calls, sending messages and deleting data can be placed behind user confirmation.

The form of the call decides how practical that is. A `send_email` tool is easy to gate, because the harness (the code that executes Claude's tool calls) sees the action by name and can ask the recruiter first. A command like `bash -c "curl -X POST ..."` is not easy to gate, since it arrives as an opaque string.